A communications officer at a university asked Claude for an open-day presentation, and the slides arrived in colors and fonts that look nothing like the university's. Her instinct is to recolor each slide by hand.

A quicker check comes first. Claude Slides, which builds decks in a conversation with Claude, can use a brand's fonts and colors when a design system is set up in Claude. When a deck doesn't look like your brand, check which design system is selected in the message box under + > Design system. She looks there and finds one from an old side project selected. To use a different design system for a deck, she chooses it in that menu before sending the request, so she selects the university's and asks again.